**Q: Our conference room needs a phone number, and another room needs to give one up. Which Zoom Phone API calls handle that for Zoom Rooms?**

Use the `phone_numbers` paths under the room:

```
POST   https://api.zoom.us/v2/phone/rooms/{roomId}/phone_numbers
DELETE https://api.zoom.us/v2/phone/rooms/{roomId}/phone_numbers/{phoneNumberId}
```

The POST assigns phone numbers to a Zoom Room, and its operation ID is `assignPhoneNumberToZoomRoom`. The DELETE removes a phone number, identified by `{phoneNumberId}`, from a Zoom Room, and its operation ID is `UnassignPhoneNumberFromZoomRoom` with a capital U. Both appear under the Zoom Rooms tag of the Zoom Phone reference in the Zoom plugin's rest-api skill (anthropics/knowledge-work-plugins), which recommends confirming exact scopes on Zoom's API Hub operation page before implementation.